Imagine a C# application whose Claude API client is configured correctly for nearly every request, while one operation needs another timeout. The Anthropic C# SDK handles this without touching the original: the operation gets temporary settings, continues to use the same connection and thread pools, and leaves the existing client as it was. The method for this is `WithOptions`, available on every client and service.